**Is the model quiet, or is the client not listening?**

Users of a Claude Fable 5.1 agent report seeing nothing between tool calls. The cause may lie in the request instead of the prompt: the model's notes on findings and next steps travel in `thinking` blocks, and a client that hasn't asked for their contents gets them blank. Confirm that updates are being requested before auditing or extending the system prompt. Blank progress-update blocks are the expected result whenever `thinking.display` is left at its default, `"omitted"`.